**Create Federation Rule: the success response**

Create Federation Rule (`POST /v1/organizations/federation_rules` on the Claude API) answers a successful request with HTTP 200. The body is a federation rule object, the authorization rule that binds an external OIDC identity to Anthropic. Its `type` is `"federation_rule"`, and its `id` is the tagged ID of the new rule. This excerpt shows those two fields of the larger object:

```json
{
  "id": "fdrl_01SDCCSbTxrXDpWc1phhtcfK",
  "type": "federation_rule"
}
```